**Skills for Claude Tag in the organization's plugin marketplace**

A skill in your organization's plugin marketplace teaches Claude Tag (Claude in Slack) how to use a tool correctly or follow a specific process, org-wide. It reaches every workspace and channel it's added to. An organization Owner adds the skill, but anyone can ask Claude to open a pull request proposing a change for an admin to review:

```text
@Claude that worked. Open a PR to the skills repo so this query pattern is part of the Datadog skill.
```